**Q: I suspect `make reset` in the long-horizon coding agent demo doesn't fully clean the EFS volume. Is that true?**

Your suspicion matches what LEARNINGS.md records in Anthropic's archived repository anthropics/riv2025-long-horizon-coding-agent-demo. A stale `agent_state.json` on EFS, the AWS file system volume the agent uses, survived `make reset`. A fix that deletes state files before the subprocess starts was applied to `bedrock_entrypoint.py`. LEARNINGS.md further suggests that `make reset` optionally delete the EFS `generated-app/` directory for a truly clean slate, sketched as a target that runs in a container mounting the volume:

```makefile
reset-efs:
    # Run inside a container that mounts the EFS volume
    aws ecs run-task ... --command "rm -rf /app/workspace/agent-runtime/generated-app"
```

The alternative it offers is documenting that `make reset` alone is not sufficient for a fully clean EFS state.